Six Opus versions (4.6, 4.7, 4.8, 5, 5.5, 5.6), four Sonnet versions (4.6, 5, 5.5, 5.6), three Fable versions (5, 5.1, 5.2), three Mythos versions (5, 5.1, 5.2) and Claude Haiku 5.5 add up to 17 Claude models. Any of them can return a conversation summary in response to the `compaction` parameter on Microsoft Foundry (hosted on Anthropic) or on either Google Cloud offering, Anthropic managed or Google managed. This is the on-demand compaction beta of the Messages API, which needs the `compact-2026-09-04` header.